**Q: Which outside tools can I hook up to Anthropic's Operations plugin, and where's the complete list?**

The README of the Operations plugin in anthropics/knowledge-work-plugins lists six MCP (Model Context Protocol) integration categories, each with example tools:

- ITSM (IT service management): ServiceNow, Zendesk
- Project tracker: Asana, Jira, monday.com
- Knowledge base: Notion, Confluence
- Chat: Slack, Teams
- Calendar: Google Calendar, Microsoft 365
- Email: Gmail, Microsoft 365

Those names are examples. The full list of supported integrations is in the plugin's CONNECTORS.md file, which is also where to look if you see unfamiliar placeholders or need to check which tools are connected.